The prompt generator is a tool built into the Anthropic Console that writes a prompt from a description of a task. A user explains what needs doing, for example "Triage inbound customer support requests," and Claude generates a high-quality prompt for that task. According to Anthropic's July 9, 2024 announcement, the model powering the prompt generator at the time was Claude 3.5 Sonnet.